**You changed a shipped file. How does the change reach the new release?**

By being made a second time. In a Docker Compose upgrade of self-hosted Claude Managed Agents, an edited file from the old archive shouldn't replace its counterpart, since that would erase what the new release changed there. The exceptions are `.env` and `compose.config.yaml`, the settings files that are copied. Anything you added yourself is carried across from the old Compose directory, with a check that relative paths in your own Compose files remain valid.